"Can we tell the customer this has never happened before?" an account manager at a machine shop asks. Nobody remembers a similar defect, and the folder of past quality reports could not be reached during the investigation.

Under the `root-cause-capa` skill in Anthropic's Claude for Manufacturing plugin, the investigation does not support that statement. The skill holds that "absence of recurrence is not evidence of a one-off." When no prior history exists, it tells Claude to say so and not to infer an isolated event from the gap.

Her case involves a missing input as well. When the quality document library is unavailable, the recurrence check, which looks for earlier instances of the problem, does not run. The result is reported as `no_searchable_history`, and that value is never read as a first occurrence. It records that there was no history to search.